A locksmith-training chat runs in both Java and Go. In each version, a conversation that a backup model rescued goes back to the original Claude model on the next turn and is refused again. Only the Java logs hint at a problem.

Neither version passes a `BetaFallbackState` to the beta client-side fallback middleware. That object remembers which fallback entry took over. With no state, every request starts at the model that you requested. Every SDK logs one warning about it except Go, which explains the quiet Go logs.

Create a state per conversation and pass it on each request. In Java, build it with `BetaFallbackState.create()` and pass it through `RequestOptions.builder().fallbackState(state)`. In Go, use `&betafallback.BetaFallbackState{}` with `betafallback.WithBetaFallbackState(state)`. Later turns then begin at the entry that answered.